A systems engineer at a logistics firm is rolling out Claude Code to shared Linux build machines. She wrote `/etc/claude-code/managed-mcp.json`, the administrator-deployed file that fixes which MCP servers load, and pasted the shipment-tracking API key into a server's `env` block so that it would just work.

That key should come out. Any user on the machine can read `managed-mcp.json`, so API keys and other credentials don't belong in its `env` blocks. Claude Code offers three ways to pass credentials per user instead:

- `${VAR}` expansion reads the secret from each user's own environment.
- OAuth or per-user headers let each user authenticate as themselves.
- `headersHelper` generates credentials at connection time.

With any of these, the shared file describes the server while the secret stays out of it. Non-secret values, such as an internal API URL, can remain in `env`.